A graduate student named Felix is writing a Python assistant that launches a local server for his field data. He has started composing a raw JSON message to ask the server what it supports, plus parsing code for the answer.

With the Model Context Protocol (MCP) Python SDK, he can drop that work. Under protocol version `2026-07-28`, discovery means learning a server's identity, capabilities and supported versions. In the Python SDK it happens while the client connects, and the results are then available on the client object. The pattern, in pseudo-code:

```python
# Pseudo Code
async with Client(stdio_client(server_config)) as client:
    if client.server_capabilities.tools:
        app.register_mcp_server(client, supports_tools=True)
    app.set_server_ready(client)
```

Inside the `async with` block, Felix checks `client.server_capabilities.tools` to see whether the server supports tools. Here `app` stands for his own AI application, which registers the server and marks it ready.